**Briefing: the Claude changelog entry on /goal**

Anthropic announced the `/goal` command for Claude Code in a Claude changelog entry titled "Set a goal and Claude Code keeps working until it is met". The entry was filed with the CLI (the command-line interface) as its surface and Engineering as its department.

**What was announced.** The entry summarized the feature in one sentence: "The new /goal command takes a completion condition and keeps Claude looping across turns until it is true." A completion condition is a description of the state in which the work counts as done. The entry's written example of one is all tests passing.

**The stated purpose.** According to the entry, the looping lets a user step away instead of needing to continually instruct Claude. The user supplies the condition when running the command, and Claude carries on from turn to turn until it is met.

**What the illustration shows.** An image of a Claude Code terminal accompanies the announcement and follows one goal through two states. The command entered is:

```
/goal the tests pass
```

The goal appears first as not yet met. It then changes to "Goal achieved". The sequence matches the entry's title: a goal is set, the work continues while it is outstanding, and the loop lasts until the goal is met.